The preserved thinking that Claude Fable 5.2 uses is sensitive to three edits a harness (the application code that builds each request) can make between requests. One is a change to the system prompt, another is a change to the tools, and the third is a change to an earlier message. Any of them invalidates the thinking blocks positioned after the changed point in the history. The Messages API's default response is to reject that request.